Claude Opus 4.6 was best in class across research, analysis, and creation, according to Anthropic's finance article of February 5, 2026. These are the three ways Anthropic said financial professionals use AI. For the research dimension, Anthropic reported that the model improved on BrowseComp and DeepSearchQA. Both benchmarks test a model's ability to extract specific information from large, unstructured data sources.